Change policy at a construction estimating firm says every upgrade needs a way back. The developer updating the access-record checker keeps the old binary and assumes that is enough.

For `axt-verify`, Anthropic's open-source verifier for the Access Transparency transparency log (beta), the `--state` file has to be kept too. That file holds progress and the last verified checkpoint, the signed statement that commits to every log entry so far. If an earlier release is given a state file that a newer release saved, it reports every event that was waiting for a checkpoint as a verification failure.

The copy must be made before the newer release runs for the first time:

```bash
cp /var/lib/axt-verify/25f6429a-3293-49bf-afed-cb312911554b.state \
   /var/lib/axt-verify/before-upgrade.state
```

On a rollback, the earlier release gets that copy through `--state`, never the file the newer release wrote.